Step 3 (connect the company's bucket) and step 4 (create the workspace that has EFS on) aren't required of everyone setting up to offer Enterprise Frontier Safeguards (EFS) on Claude Platform. A company skips both when all of its customers hold their own key and bucket. The condition covers every customer: if even one doesn't hold its own key and bucket, the exemption doesn't apply. Accepting the terms and checking access remain in either case.